Finding which data and features best predict clinical drug toxicity is one job that a company quoted on Anthropic's life sciences page gives to Claude agents. Given the right MCP servers, the company says, those agents can query databases and storage services directly, then interpret, transform and test correlations in the data. The company is Axiom, which builds AI for drug toxicity prediction. Axiom also reports consuming billions of tokens in Claude Code, the tool it uses to write many of its pull requests.